**Trusting only your own approvals**

With async tools in Claude Managed Agents, the agent calls tools from scripts, and a script holding a Developer API key or a Claude API access token can confirm its own call. Don't give the agent such a credential. The Python reference client adds a local check as well. It writes down each call ID at the moment it decides to allow the call, and it refuses to execute an `ask` custom tool that it never wrote down. The refusal is a `PermissionError`, reported as an error result, and the record is the `approved` set.

```python
approved: set[str] = set()

if result == "allow":  # this client's own decision
    approved.add(call.id)
```